**MCP Sampling: deprecation and migration**

Sampling is a Deprecated feature of the Model Context Protocol (MCP) specification: it remains specified, but it is scheduled for removal and new implementations SHOULD NOT adopt it. SEP-2577 deprecated Sampling in specification revision 2026-07-28. The earliest removal, when Sampling becomes eligible to be removed, is the first revision released on or after 2027-07-28. The migration path from Sampling is to integrate directly with LLM (large language model) provider APIs.